A developer who writes an application in Java and wants it to call the Claude API can use a library made for that purpose. Such a program might need to send the user message "Hello, Claude" to a model and get a message back. The library that provides this access from Java code is the Anthropic SDK for Java, distributed as the artifact `com.anthropic:anthropic-java`.